**Where is the coverage list for Claude's AI-generated text marking?**

*Which Claude models and platforms get watermarked? Link, please. Also want something on how it works.*

Two Anthropic pages answer those two questions about Anthropic's text watermark, the mark carried by text that supported Claude models generate.

For coverage, read the support article "How Claude marks AI-generated content", which lists the covered models and platforms: https://support.claude.com/en/articles/16266773-how-claude-marks-ai-generated-content

For background, read the news post "How Claude's text watermark works": https://www.anthropic.com/news/claude-text-watermark

Use the support article to check whether the model you call and the platform you call it on are included. The news post is the one to read for an explanation of the watermark itself.